A product manager at a travel booking company liked to try Claude's early features as soon as they came out. Her company preferred to buy through Amazon Web Services (AWS), and she worried that going through AWS would leave her team waiting while others already had the newest releases.

Anthropic addresses timing in its announcement that Claude Platform on AWS is generally available. According to Anthropic, "New features and betas arrive the same day they reach the Claude API." The statement includes betas as well as new features. Claude Platform on AWS is the offering that lets AWS customers use the full Claude Platform through AWS, on infrastructure that Anthropic manages. By Anthropic's account, the manager can plan on same-day access while her company authenticates with AWS IAM and pays on a single AWS invoice.